**Q: I ran `/logout` in Claude Code on my laptop, and an MCP server signed me out on my desktop too. Isn't logout supposed to be local?**

Not entirely, as of Claude Code 2.1.347 (December 14, 2026). That release changed `/logout` and `claude auth logout` to ask MCP (Model Context Protocol) servers to revoke recently used logins where possible. Some servers respond by also signing you out on your other computers, which matches what you saw.

Revocation doesn't always succeed. The same release added a warning to both commands that names the MCP server logins that could not be revoked, so read the output after logging out to see which ones were left.